Claude Fable 5 takes longer turns by default. At higher settings of effort, the control that trades off intelligence, latency, and cost, a single request on a hard task can run for many minutes. This is especially so when the task involves gathering context, building, and self-verifying. Autonomous runs can go on for hours. Teams adjusting to Claude Fable 5 find this to be one of the largest shifts they encounter.